**Why does the tag key listing give me both `key` and `id`? Can I keep just one?**

Keep both, because two calls in the beta Admin API for Claude Enterprise project tags refer to a tag key differently. A tag key is the category you report on, such as `cost_code`.

Adding a value to the tag key's list takes the `id`. Setting tags on a project takes the `key`, the name, inside the `tags` map. In the Python SDK:

```python
client = anthropic.Anthropic()

# by ID
client.beta.organization.apps.project_tag_keys.values.create(
    "tkey_011CApj74oBi3YEPAowfXi4W",
    value="CC-4410",
)

# by name
client.beta.organization.apps.projects.tags.update(
    "claude_proj_01KGp4eZNug9ri4kE35RSppq",
    tags={"cost_code": "CC-4410"},
)
```

Removing a project's tag also uses the name. Both fields come from `client.beta.organization.apps.project_tag_keys.list()`.